After two years of false starts, Samir finally has customers who love his bookkeeping tool for freelance photographers, and he asks a mentor what could still go wrong. Anthropic's Founder's Playbook, a guide to building an AI-native startup, calls finding product-market fit the hardest problem in the early startup lifecycle. At the Launch stage, it says, the founder's challenge becomes keeping that fit, because a company with real traction may still fall apart if the organization supporting the product can't keep up.

The guide names four failure modes for Samir to watch. Technical debt comes due as traffic and new features expose earlier shortcuts. The founder becomes the bottleneck. Security and compliance are no longer deferrable. And the company expands before it is ready, chasing new markets or funding opportunities that look like growth but can be where product-market fit "goes to die."